**A mod's hook was running when the hooks worker went away**

An installed mod can crash the hooks worker in Claude Code, and that crash is one way for the worker to disappear partway through a hook. The remedy lies in the mod itself, so start by reading which mod and which event Claude Code names, then fix that mod. Claude Code supplies both names in the error `the hooks worker was lost with <mod>'s <event> hook in flight`. The CLI, the Desktop app and cloud sessions share this error, because all three wrap the same Claude Code CLI.